Asking where the mouse pointer currently sits, as an (x, y) pixel coordinate, is possible in computer use, which gives Claude general desktop control. The same request has no matching action in Anthropic's Browser Automation Demo (browser-use-demo in the claude-quickstarts repository), which focuses exclusively on browser-based tasks. The action that the browser demo omits is called `cursor_position`.